**Hi all, I'm tidying up old automation and found a job from 2026 that adds people to our Claude Console organization with an API key. Should I expect it to still behave the same?**

Don't assume so. The default for API keys changed on January 7, 2027: from then on, an API key in a Claude Console organization could no longer perform sensitive actions by default. Inviting members was the example given for such an action, and that is precisely what your job does. It was only an example, though, so the category is wider than invitations. While you are cleaning up, look at any other key-based script that acts on the organization and test it under the new default.